**Q: I'm looking at Task Manager for GoHighLevel in the Claude marketplace, and I may add other MakeBox plugins for GoHighLevel later. My understanding is that a single MakeBox plan is enough for all of them. Have I got that right?**

That matches what the listing says. According to the Task Manager for GoHighLevel listing, one MakeBox plan covers all the MakeBox tools for GoHighLevel and all MakeBox plugins for GoHighLevel. On those terms, the plan you use for Task Manager for GoHighLevel is the same one that covers any other MakeBox plugin for GoHighLevel you add.